**Three months from now, what will I need on hand to renew the certificate on a manually installed MCP tunnel?**

You'll need `data/ca.key`, the private key of the CA you generated. On the Helm path without programmatic access for MCP tunnels on Claude Platform (research preview), the signing command uses `-days 90`, so the server certificate lasts 90 days, and the chart installs no cert-renew CronJob. At renewal time you sign a fresh server certificate with that CA key, so store it somewhere durable and secure. The public half, `data/ca.crt`, is handled differently: during setup you register it in the Claude Console yourself, since the setup component that would otherwise register a CA with Anthropic doesn't run in this mode.